Q4, "Outputs", in the launch-your-agent skill's founder interview asks "What artifact comes out, and where does it need to land?" The answer decides how a Claude Managed Agents build produces its results. For a Markdown, text or JSON report, the default applies: the agent writes it to `/mnt/session/outputs/` and it is fetched through the Files API. A spreadsheet, deck, document or PDF maps to the matching Anthropic skill, which is `xlsx`, `pptx`, `docx` or `pdf`.